For data needed once a day, an automatically delivered report or CSV often beats a live integration outright, because no token can expire, no rate limit applies, vendor API changes do not affect it and nothing is billed per task. The drawbacks are latency and the fact that the export can fail quietly. A staleness check is documented together with the setup in `paths.md`, section 3. That comparison is the position of `discovery.md` in the build-connector skill of Anthropic's small-business plugin, which refuses to treat scheduled exports as second best.